Picture an operator who removed some access after upgrading self-hosted Claude Managed Agents and now plans to return to the previous release. The rollback could bring that access back, and it could also lose the credentials of the deployment's workload authorization grants. For this reason, a deployment that uses workload authorization grants needs its operator to go through the grant rollback rules first and continue only afterward.